**Q: Edited my grader, now the eval runner in `/claude-api hillclimb` won't start. Bug?**

That refusal is intended. Before the improvement loop begins, the `/claude-api hillclimb` workflow has you name the harness paths: the runner script, the grader and any file that the eval command executes. It records them as repo-relative paths in `_state.json.harness_paths`, a field of the loop's state file.

The runner refuses to start when any listed file has changed since you last ran it with `--approve-harness`. Your grader is one of those files, so your edit tripped the check. Review the change, and if it is what you want, run the runner with `--approve-harness` so that later rounds can proceed with the edited grader.